An engineering lead keeps four kinds of databases in view. Interns practice on the free edition, the main product runs on the enterprise edition, developers test in a container on their laptops, and a newer service lives in the hosted cloud offering. He would rather adopt one Claude plugin than hunt for four.

The MongoDB (Self-Managed MCP) plugin in the Claude marketplace covers all of these cases. Its listing names four kinds of deployment: MongoDB Community, MongoDB Enterprise Advanced, a local dev container via Atlas CLI, and Atlas clusters. The plugin reaches each one the same way, through a self-managed MongoDB MCP Server using a connection string. The lead's interns, product engineers, laptop testers and cloud team can therefore all add the same plugin and point it at their own deployment.